A platform engineer named Dana keeps six Model Context Protocol (MCP) servers in one `mcp.json` file. She is used to naming a single entry when she runs the MCP Inspector CLI, so she looks for the same option in the terminal interface. Finding none, she considers splitting the file into six small ones.

Splitting is unnecessary. The MCP Inspector's TUI client, its terminal interface, differs from the CLI here: it has no `--server <name>` flag for picking one entry. It reads a catalog or config file, loads every server in it, and shows them in an on-screen list:

```bash
mcp-inspector --tui --catalog mcp.json
```

Dana moves through the server list with the `Up` and `Down` arrows while that pane has focus, then presses `c` to connect to the selected server. The choice happens after launch, on screen, rather than on the command line.